**`oauth-authorization-server` in MCP**

`oauth-authorization-server` is the default well-known URI suffix defined in RFC 8414. The 2026-07-28 revision of the Model Context Protocol (MCP) specification specified that MCP uses this suffix for authorization server metadata discovery. The change was tracked as SEP-2351 and appeared among the minor changes since the previous revision, 2025-11-25.